"Move what's left" moves the work still remaining in standalone Claude Design to Claude after roles or files have been fixed. It appears in the banner and in the Claude Design menu on the Artifacts page, and it skips anything that has already moved. When someone has rebuilt a project by hand in Claude, the original still moves and arrives as a separate artifact, while the rebuilt version doesn't change.